**Counting deleted Claude Code agents**

*To total our deleted agents, I add the number of `ccr_agent_deleted` events to the length of every `cascaded_agent_ids` list. The result looks too high. Why?*

That sum counts some agents twice. In the Claude API's compliance feed (`GET /v1/compliance/activities`), `cascaded_agent_ids` lists Slack channel agents deleted along with their workspace's agent. Each normally also has its own `ccr_agent_deleted` event, possibly dated later, with `cascaded_from_agent_id` set to the parent agent's ID. On those events `cascaded_agent_ids` is always empty and `cascaded_agent_ids_truncated` is always false. Counting only events is unreliable too, because earlier deletions may have no such events and others may lack some. Count distinct agent IDs across `agent_id` and `cascaded_agent_ids` instead. The list is capped at 100 entries, with `cascaded_agent_ids_truncated` true when more were deleted.